A property-management startup lets staff name each building's collection of agent notes however they like. A developer wrote a small function that lowercases the name and swaps spaces for hyphens to guess the folder, and names with punctuation keep breaking it.

The function is unnecessary. When a Claude Managed Agents session attaches a memory store (beta), a persistent document collection mounted under `/mnt/memory/` in the sandbox, the exact location is returned in the `mount_path` field of the session's memory-store resource. Read it from there instead of building it by hand.

The field's spelling depends on the SDK: `mountPath` in Java and PHP, `MountPath` in C# and Go. The homemade version failed because the real naming rule replaces every non-alphanumeric run, not only spaces, with a single hyphen.